**Q: So if our site shows up more in AI answers, does Automations.app's AI Search & SERP plugin count that as traffic and conversions? I'm new to this and assumed it all gets rolled into one figure.**

It keeps them apart. The relevant skill is ai-search-referral-attribution, and the plugin's Claude marketplace listing says it evaluates visibility in AI answers separately from observable referrals, organic visits and conversions. The evaluation includes clear attribution windows (the time spans in which a visit or conversion is credited to a source), along with caveats about the denominator and about missing sources. The skill is among the 12 independent skills in the plugin, whose name uses SERP for search engine results page.